**How do CLAUDE.md and skills show up in transcripts?**

*Since the Compliance API hides the system prompt for local Claude Code sessions, I assume `CLAUDE.md` is hidden as well?*

That assumption is wrong. Project instruction files such as `CLAUDE.md` do appear in local session transcripts, as ordinary user-role content, even though the system prompt itself is never returned.

Skill content is conditional: it appears when the client sends it as message content. When it does, nothing sets it apart from other user text.

For anyone processing these transcripts in a Claude Enterprise organization, the consequence is that user-role text isn't necessarily something the person typed. It might be a project instruction file or skill content that the client included.